`model_usage` consists of four token counts on the `span.model_request_end` event in Claude Managed Agents:

```json
"model_usage": {
  "cache_creation_input_tokens": 0,
  "cache_read_input_tokens": 6656,
  "input_tokens": 3571,
  "output_tokens": 727
}
```

Two of the counts concern the cache, one for creation and one for reads, and the other two are `input_tokens` and `output_tokens`. The object exists for cost tracking and efficiency analysis. Turning cache reads into money takes the model's own rate, because the price of a cache read differs by model.